**Vim keys and emoji shortcodes at the Claude Code prompt**

Typing a `:shortcode:` in Claude Code's prompt input can bring up emoji suggestions and replacement; the setting that turns this off is `emojiCompletionEnabled`. Anyone who prefers vim key bindings while writing a prompt gets them through `editorMode`. Each key is valid in `~/.claude/settings.json`, `.claude/settings.json`, `.claude/settings.local.json`, and the managed settings an organization deploys.